A slide added late to a presentation should look like its neighbors and use the figures the deck already contains. Suppose a fintech deck mentions AI in several places and has no slide that gathers those ideas. The new slide can take its growth data from the other slides, arrange the material in a structured format, and carry the deck's fonts, colors, and spacing. Claude for PowerPoint handles this when asked to add a slide to an existing deck.